# Briefing: The Zoom Plugin's Immersive-Mode Guide

**Where it lives.** Anthropic's knowledge-work-plugins repository on GitHub contains a Zoom plugin at `partner-built/zoom-plugin`. Its `zoom-apps-sdk` skill includes an example guide to immersive mode in the Zoom Apps SDK Layers API, which swaps the standard gallery view for a custom video layout.

**Setup.** The quick start imports `zoomSdk` from `@zoom/appssdk` and calls `zoomSdk.config()` with `version: '0.16'`. Eight of the declared capabilities come in pairs: `runRenderingContext` and `closeRenderingContext`, `drawParticipant` and `clearParticipant`, `drawImage` and `clearImage`, `drawWebView` and `clearWebView`. The remaining ones are `getRunningContext`, `getMeetingParticipants`, `onParticipantChange`, `postMessage`, `onMessage`, `sendAppInvitationToAllParticipants` and `onRenderedAppOpened`.

**A limit to plan for.** The `drawWebView` method embeds the app's webview as an interactive overlay, placed with `x`, `y`, `width`, `height` and `zIndex`. Each rendering context, opened by `runRenderingContext`, can hold just one webview.

**Cleanup.** Every drawn element has its own removal call. `clearParticipant({ participantUUID })` removes a video feed. `clearImage({ imageId })` removes an image, using the ID that `drawImage` returned. `clearWebView()` needs no parameters, according to TypeDoc v0.16.36.

**The complete example.** A class named `PodcastLayout` enters immersive mode, draws a gradient background from a canvas and arranges the hosts, with one host centered or two placed side by side. It keeps the arrangement current with an event listener:

```javascript
zoomSdk.addEventListener('onParticipantChange', async () => {
  const { participants } = await zoomSdk.getMeetingParticipants();
  await this.layoutParticipants(participants);
});
```

Here `layoutParticipants` is the class's method for positioning the hosts. Its `stop()` method ends the layout by calling `closeRenderingContext()`.